# What developers are offered: suggestions, trust text, and the official marketplace in Claude Code

Three administrator controls shape how developers meet plugins in Claude Code. A marketplace here means a catalog that plugins are installed from.

**Install suggestions.** The managed setting `pluginSuggestionMarketplaces` names the marketplaces whose plugins may show up as install suggestions in the terminal. Claude Code's built-in tips are unaffected by it.

**The trust warning.** The `/plugin` details pane shows a trust warning, and the managed setting `pluginTrustMessage` adds the organization's text to the end of it. The warning's own wording stays unchanged. Timing differs for one install path: on v2.1.339 or later, a user who types `/plugin install` with `name@marketplace` or a git address sees the organization's text after the install.

**Automatic registration of the official marketplace.** Interactive terminal sessions auto-register the official marketplace. To stop that, deliver `CLAUDE_CODE_DISABLE_OFFICIAL_MARKETPLACE_AUTOINSTALL=1` as an environment variable through the `env` block in managed settings. Three details matter before rollout:

1. A marketplace that is already registered isn't removed.
2. The variable may be unnecessary, because the `strictKnownMarketplaces` allowlist and the `blockedMarketplaces` blocklist gate the same auto-registration without it.
3. The effect outlasts the variable. Once a machine has started with it set, unsetting it doesn't bring auto-registration back on that machine.